Video-interview and keystroke products bring state biometric laws (IL BIPA and TX / WA analogs) into a launch review, and background or verification products bring in FCRA. The same list includes state AI-hiring laws, with IL AIVIA, NYC Local Law 144 and CA / CO / UT / NJ analogs under consideration or enacted, plus the ADA, Title VII and EEOC guidance on AI in hiring. This is the employment/HR tech sector overlay of the launch-review skill in the product-legal plugin of Anthropic's claude-for-legal repository.